**Limits of a personal account in the Microsoft 365 connector**

A personal Microsoft account, connectable to Claude on Free, Pro, Max and Ultra plans, covers less than a work or school account. It leaves out SharePoint, Teams, meeting summaries, inbox rules, automatic replies, shared mailboxes, shared calendars, and finding times when other people are free. File search is confined to your own OneDrive, including shared items you've added to it; shared drives and team sites aren't searched.